A cardiologist planning a heart failure study has settled on what to measure but not on when to measure it. He has been opening finished studies one by one and noting how long each waited before assessing its outcomes.

Claude can gather this through the ClinicalTrials.gov connector, which reaches the NIH/NLM registry of over 500,000 trials. After clicking "Connect" for "ClinicalTrials.gov" in Settings > Connectors, he asks about the measurement timeframes of precedent studies:

```
Analyze endpoints for completed heart failure trials - what timeframes do they use?
```

The prompt fixes the condition, limits the scope to completed trials and asks for the timeframes attached to the endpoints, meaning the trials' outcome measures. The connector's `analyze_endpoints` tool compares outcome measures across trials, and `get_trial_details` returns one trial's primary and secondary endpoints with their measurement timeframes, given its NCT identifier.